Logged in over SSH to a headless build server, Lukas notices a file he never asked for, with his OAuth tokens readable inside it. The MCP Inspector created it. When the keychain probe fails on a host, the Inspector automatically stores secrets in `~/.mcp-inspector/secrets.json`, and the file is unencrypted unless a key is supplied. This happens on Linux without libsecret or a running Secret Service, on a headless server or SSH session with no D-Bus session, and on Android/Termux.

The file has mode `0600`, which keeps out other non-root users. It does not keep out root, backups or copies of his home directory, or any program running as Lukas, including the stdio servers that the Inspector starts. He can restore a keychain, encrypt the file with `MCP_INSPECTOR_SECRET_KEY_FILE`, or set `MCP_INSPECTOR_SECRET_STORE=memory`.